**I maintain an MCP SDK. Is there a required layout for extensions, like a plugin system?**

No layout is mandated. SEP-2133, the Model Context Protocol extensions proposal created 2025-01-21 (status Final), does not prescribe how an SDK structures or packages extensions. You may offer extension points, a plugin system, or any other mechanism you see fit.

The freedom covers structure and packaging, while the behavioral rule still applies: any extension your SDK implements MUST be disabled by default and require explicit opt-in. Your documentation SHOULD also list the extensions you support. SEP-2133 is kept as a historical record of the accepted design, so refer to the current MCP specification for later changes.